**Someone changed a resource on one of our agent sessions. Does the Claude Compliance API log that, and can I tell which resource it was?**

It does, under the activity type `platform_agent_session_resource_updated`. The activity feed at `GET /v1/compliance/activities` records this type when a resource attached to an agent session is updated. Two string fields identify what changed. `resource_id` is the updated resource, in a form like "resource_01HX...", and `session_id` is the agent session that the resource belongs to, in a form like "session_01HX...".

To list only these activities, filter by type:

```
GET /v1/compliance/activities?activity_types[]=platform_agent_session_resource_updated
```

Attaching and removing a resource are separate types: `platform_agent_session_resource_added` and `platform_agent_session_resource_deleted`. The `activity_types[]` filter cannot be combined with `exclude_activity_types[]`.